Grabbing only the first item of Claude's reply seemed safe to the author of a changelog-watching bot. Then the first item turned out to be a sentence, and the two web actions behind it were dropped.

A response that uses Claude's browser use tool (`browser_toolset_20260801`) can hold several `tool_use` blocks, sometimes after a text block. This `content`, from claude-opus-5-6, shows the pattern:

```json
[
  { "type": "text", "text": "I'll open the documentation and read the page to find the getting-started instructions." },
  { "type": "tool_use", "id": "toolu_01NRLabsLyVHZPKxbKvkfSMn", "name": "navigate",
    "toolset_name": "browser", "input": { "url": "https://example.com/docs" } },
  { "type": "tool_use", "id": "toolu_01UvHU5cDyTZ2vXKf5wCkPqR", "name": "read_page",
    "toolset_name": "browser", "input": { "filter": "interactive" } }
]
```

The bot's executor, the code that drives the browser and produces tool results, should loop over every `tool_use` block and keep their order: `navigate` runs first and `read_page` second.